**The `tool_input` attribute of Cowork's `tool_result` event**

`tool_input` holds the JSON-serialized arguments of a tool call on the `tool_result` event, which Cowork exports through OpenTelemetry monitoring for Team and Enterprise plans. It applies to all tools, including MCP tools. Two limits shape the value: individual strings over 512 characters are truncated, and the entire string is limited to about 4K characters. Whether events include tool inputs at all depends on the content capture settings.